TAMKO Building Products keeps a single knowledge base across every one of its plants, and it sits behind the connections that link Claude to the company's systems. It holds about 350,000 sensor tags and 47,000 documents. Chairman and CEO David Humphreys described the setup as "secure by design," meaning that Claude can only see what the employee using it can already see.